To keep Claude Code from hitting `400` limit errors at an LLM gateway whose context cap is lower than the model's native window, configure two limits in advance. The output token setting should sit under the gateway model's output limit, and that value goes in `CLAUDE_CODE_MAX_OUTPUT_TOKENS`. The auto-compact window should equal the gateway's limit, though it can't be set lower than 100,000 tokens, and it goes in `CLAUDE_CODE_AUTO_COMPACT_WINDOW`.